Anyone looking on PyPI (the Python Package Index) for the command-line tool behind the Preset CLI Skills plugin should search for `superset-sup`. That package is how the tool is distributed, according to the plugin's Claude marketplace listing. The tool itself, which drives the plugin's shell, scripting and CI/CD workflows, goes by the shorter name `sup`.